**I wrote a little checker script and want Claude Code to run it each time, before it uses the Bash tool. What goes in my config?**

Add a hook, meaning a command Claude Code runs at a lifecycle point, to settings.json under the `PreToolUse` event with the matcher `Bash`:

```json
{
  "hooks": {
    "PreToolUse": [
      {
        "matcher": "Bash",
        "hooks": [
          { "type": "command", "command": "~/.claude/hooks/check-bash.sh" }
        ]
      }
    ]
  }
}
```

With this in place, `~/.claude/hooks/check-bash.sh` runs ahead of every Bash tool call; change the path to point at your own script. The block works in user, project, local, or managed settings, and it merges with hooks defined in the other scopes.